**`num_environment_variables` and `num_packages` (Claude Compliance API)**

`num_environment_variables` and `num_packages` are optional counts in the `anthropic_cloud` config, which summarizes an Anthropic-hosted environment in activities from `GET /v1/compliance/activities`. The first is the number of environment variables set. The second is the number of distinct package specs to install, counted across every package manager. The Claude Compliance API never records variable names, variable values or package specs. Either count may be absent on activities recorded before the field was introduced.